**Naming a file on the `ant apply` command line**

Naming a file explicitly stops `ant apply` (`ant` CLI 1.30.0 or later) from skipping it. Normally the command passes over files whose Claude API resource kind it can't infer from a top-level `type` field, the parent directory, or the file name, READMEs and CI configuration among them. Once such a file is named, the format decides the outcome: Markdown is treated as an agent, and YAML or JSON produces an error.

```bash
ant apply notes.md     # no inferable kind: treated as an agent
ant apply notes.yaml   # no inferable kind: error
```